**Q: I keep seeing two similar types in the Managed Agents beta for Amazon Bedrock, one ending in `EventParams` and one in `InputEvent`. How do they differ?**

They describe sendable events from two sides. `BetaManagedAgentsBedrockEventParams` is the union type for the event parameters that can be sent to a session. `BetaManagedAgentsBedrockInputEvent` is the union type for events that can be sent to a session, in the form that the server returns them.

Each union has six variants, among them user message, user interrupt and user tool confirmation. On the parameters side those three are `BetaManagedAgentsBedrockUserMessageEventParams`, `BetaManagedAgentsUserInterruptEventParams` and `BetaManagedAgentsUserToolConfirmationEventParams`. On the returned side they are `BetaManagedAgentsBedrockUserMessageEvent`, `BetaManagedAgentsBedrockUserInterruptEvent` and `BetaManagedAgentsBedrockUserToolConfirmationEvent`.